Two separate permissions stand between a new bucket and its use with Enterprise Frontier Safeguards, which is in beta on Claude Platform on AWS. One lets you connect the storage destination, and the other lets you run **Test setup** in the Claude Console. In a custom IAM policy, they are `aws-external-anthropic` actions scoped to `Resource: "*"`. Connecting is `RegisterAccountExternalStorage`, while running the test is `ActivateAccountExternalStorage`.